A computer science lecturer named Tomás is updating a slide on developer tools, and a student has asked him where Anthropic's coding assistant actually runs. He wants a one-line description in the company's own words.

The page for Anthropic's webinar "Claude Code: Foundations" supplies one. It calls Claude Code "the agentic coding tool that lives in your terminal and your repo." Two places are named there: the terminal, where a developer types commands, and the repo, the repository that holds a project's code. The word "agentic" matches what the webinar demonstrates, a loop in which the tool reads, plans, acts and observes.

Tomás can quote the phrase and attribute it to Anthropic. A student who wants more can join the webinar, which shows the CLI being installed and pointed at a real repo.